Before recommending a location add-on to her colleagues, Priyanka, an operations lead at a tour company, wants a full inventory of what it contains. A short description is not enough for her comparison sheet.

The TomTom Maps plugin in the Claude marketplace publishes that inventory. It lists 15 tools:

- `tomtom-geocode`
- `tomtom-reverse-geocode`
- `tomtom-fuzzy-search`
- `tomtom-poi-search`
- `tomtom-nearby`
- `tomtom-poi-categories`
- `tomtom-area-search`
- `tomtom-ev-search`
- `tomtom-search-along-route`
- `tomtom-routing`
- `tomtom-reachable-range`
- `tomtom-ev-routing`
- `tomtom-traffic`
- `tomtom-dynamic-map`
- `tomtom-data-viz`

Every name starts with the prefix `tomtom-`. The tools belong to the TomTom Maps MCP Server, which its listing describes as giving access to TomTom's location services, including search, routing, traffic and dynamic map rendering. Priyanka can copy all 15 names into her sheet.